**If I hook Claude Desktop up to BigQuery, doesn't everything get relayed through Anthropic's servers? I assumed all connectors were proxied.**

Not in this setup. When Claude Desktop runs on third-party inference and uses Google's remote MCP servers, such as the BigQuery server, the user's device connects straight to Google. Each user's Google tokens remain on that device, and Anthropic's infrastructure carries none of the Google data.

The data does still leave the device in one direction. Anything Claude reads from Google, a query result for example, is added to the conversation, and the conversation is sent to your organization's inference provider. So the party that receives what Claude read is the provider you deployed on.